**Learning output style in Claude Code**

Learning is one of the built-in output styles in Claude Code, where an output style is a set of instructions for Claude's role, tone, and response format across a session. It includes the same `Insight` blocks as the Explanatory style, which are short explanations of the choices behind the code. Learning also asks you to write part of the code. Claude does the routine implementation itself. At a piece that involves a real design decision, such as error handling, a data structure, or business logic with more than one valid approach, it leaves a few lines for you.